`sessions.events.send` is the call that the Slack × Claude Managed Agents quickstart (`managed-agents/slack` in anthropics/claude-quickstarts) recommends for follow-up messages in threaded conversations. By default the bridge calls `sessions.create` on each @mention, which yields a fresh session with no memory across turns. Its `skill.md` says to cache a mapping from the Slack thread's `thread_ts` value to the session's ID, and to send follow-ups with `sessions.events.send` instead of creating another session:

```
thread_ts → session_id
```